Flagging a down round or another negative signal on the deal digest slide takes muted red `C0392B`, and flagging a standout positive, for example a new unicorn (post-money valuation crossing $1B) or an outsized round, takes muted green `2E7D32`. Red is limited to a small dot, tag or single highlighted word and is never a fill or background; green is kept equally minimal. If nothing in the data merits a flag, no indicator color is used, and a fully monochrome slide counts as correct. These are the semantic color rules of S&P Global's funding-digest skill.